An IT administrator reviewing plugins for her team wants to know which tool names she will see when Claude looks things up or works on websites through TinyFish, and which names concern jobs already started.

The TinyFish plugin's marketplace listing gives the names. Its search, fetch and automation tools include:

```
search
fetch_content
run_web_automation
run_web_automation_async
```

These correspond to the plugin's core functions of web search, reading pages, and automating website tasks. A second group covers the management of runs and batches:

```
get_run
list_runs
cancel_run
batch_status
batch_cancel
```

Three of these names refer to runs (`get_run`, `list_runs`, `cancel_run`) and two refer to batches (`batch_status`, `batch_cancel`). Each kind has a tool with "cancel" in its name.